Ruth trains new advisors at her firm. A trainee asks why Claude sometimes makes them pick between overlapping systems, yet never asks them to choose between the client-record system and the meeting-notes tool.

In the `pre-meeting` skill of Anthropic's Claude for Financial Advisors plugin, overlapping systems normally lead to one question about which is the book of record. Two routes, however, are defined in advance and not asked about.

First, the CRM's household record is the book of record, and the meeting-intelligence tool (Zocks) only colors it. Second, the held-away alts check reads an alts platform only when the prep document doesn't already read its holdings.

Ruth can tell the trainee that two CRMs or two portfolio platforms will prompt a question, while these two cases follow the fixed rule with no choice put to the advisor.